An engineer is about to create the first user profile for a non-promptable offering that will give customers Enterprise Frontier Safeguards (EFS). The deployment is on Claude Platform on AWS. The engineer should pause, because that environment is treated as a cloud platform, and on cloud platforms a question precedes profile creation for non-promptable offerings: which requirements apply? The account team supplies the answer.